# The Write Commands of the Claude API Memory Tool

The memory tool lets Claude keep files under `/memories` that persist between conversations. It is a stable feature that needs no beta header, and it is enabled with the `tools` entry `{"type": "memory_20250818", "name": "memory"}`. The tool is client-side: a supported model such as Claude Opus 5.6 (`claude-opus-5-6`) requests an operation in a `tool_use` block, and the application's handler runs it and replies with a `tool_result` block. Five commands change stored data.

**`create`** makes a new file. It carries a `path` and the contents in `file_text`:

```json
{
  "command": "create",
  "path": "/memories/notes.txt",
  "file_text": "Meeting notes:\n- Discussed project timeline\n"
}
```

**`str_replace`** swaps `old_str` for `new_str` in the file at `path`. The `new_str` field is optional, and leaving it out deletes `old_str` with nothing put in its place.

**`insert`** adds `insert_text` after the line numbered `insert_line` in the file at `path`. A value of `0` puts the text at the very beginning.

**`delete`** removes the file or directory at `path`. A directory is removed recursively, with everything inside it.

**`rename`** renames or moves a file or directory from `old_path` to `new_path`. It never overwrites: when the destination is taken, the handler answers `"Error: The destination {new_path} already exists"`.

Each command has a recommended success string:

| Command | Success result |
|---|---|
| `create` | `"File created successfully at: {path}"` |
| `str_replace` | `"The memory file has been edited."` followed by a line-numbered snippet of the edited file |
| `insert` | `"The file {path} has been edited."` |
| `delete` | `"Successfully deleted {path}"` |
| `rename` | `"Successfully renamed {old_path} to {new_path}"` |

These strings are recommendations. Claude reads whatever text the tool result contains, so an application can return different wording if it needs to.